**Which awkward cases to try against an MCP server**

Send a Model Context Protocol (MCP) server inputs that are invalid, request a prompt while leaving out an argument it requires, and issue several calls concurrently. These three situations show how the server behaves outside the well-formed, one-at-a-time path, and they make up the core of edge-case testing with the MCP Inspector. In the Inspector's four-step development workflow this is step three, called "Test the edges". If the server is reached over HTTP, the same step also includes testing both protocol eras.